No TLS 1.0 or 1.1 is accepted at the front door of a Claude apps gateway deployed with the example AWS Terraform module from anthropics/claude-code. Traffic to the gateway's ECS Fargate service arrives through an internal Application Load Balancer, and the module fixes the security policy on that load balancer's listener. The policy name it pins to shut out those older protocol versions is `ELBSecurityPolicy-TLS13-1-2-2021-06`.